**Q: Each person who installs my Claude Code plugin has their own API key and database URL. Do those have to be hardcoded in the MCP config?**

They don't. Model Context Protocol (MCP) configurations in Claude Code plugins can pull variables from the user's shell through environment variable substitution. The mcp-integration skill in Anthropic's plugin-dev toolkit shows it this way:

```json
{
  "env": {
    "API_KEY": "${MY_API_KEY}",
    "DATABASE_URL": "${DB_URL}"
  }
}
```

In that block, `API_KEY` takes its value from the shell variable `MY_API_KEY`, and `DATABASE_URL` takes its value from `DB_URL`. As a best practice, the skill says to document all required environment variables in the plugin README.